An internal approval tool for Claude Enterprise can show admins who has asked for more spending room and let them say yes or no. It would call `GET /v1/organizations/spend_limit_increase_requests` for the list and `GET /v1/organizations/spend_limit_increase_requests/{id}` for a single request, then send the decision with `POST /v1/organizations/spend_limit_increase_requests/{id}/approve` or `POST /v1/organizations/spend_limit_increase_requests/{id}/deny`. These four endpoints, which list requests along with the context needed to decide, are the spend limit increase requests resource of the Spend Limits API.